Zero data retention is what Anthropic, in its September 1, 2026 announcement, said eligible customers receive during the wait for its new offering. The arrangement covers two models, Claude Fable 5 and Claude Fable 5.1, and it lasts until the offering is ready. The offering being waited on is Enterprise Frontier Safeguards (EFS).